A procurement lead keeps five separate playbooks for vendor onboarding, and every new colleague has to collect them one at a time, along with the tool connections each one relies on. She wants a single thing to hand over.

In Claude Cowork, that single thing is a plugin: a packaged set of skills built around a job. A skill is one playbook, so each of her five playbooks corresponds to one skill. A plugin holds several skills together with the connectors and subagents that those skills depend on, a subagent being a purpose-built helper that a skill spins up for one part of the work. Because her playbooks all serve the job of onboarding vendors, a plugin fits. She manages plugins in Cowork under Customize → Plugins.